`sudo install` copies a new self-supplied certificate authority (CA) into `data/own-ca/` on a Docker Compose Claude Enterprise MCP tunnel, and setup then runs. Work from the deployment directory, on the first host if you added hosts, with `/path/to` replaced by the new CA's directory.

```bash
sudo install -m 0400 -o 65532 -g 65532 /path/to/ca.crt /path/to/ca.key data/own-ca/ &&
  docker compose run --rm -T setup
```

It overwrites the old files. Before the first run only, store the output of `sudo cat data/own-ca/ca.crt` with the old `ca.key` in your secrets manager, and keep both until the old CA is revoked.